**Questions about Claude models and limits, September to October 2025**

*Which models launched in this period?*
Two did. Claude Sonnet 4.5 came out on September 29, 2025, and Claude Haiku 4.5 followed on October 15, 2025.

*How were they positioned?*
Anthropic's launch description of Claude Sonnet 4.5 was its best model for complex agents and coding, with the highest intelligence across most tasks. Claude Haiku 4.5 was introduced as the fastest and most intelligent Haiku model to that date, with near-frontier performance. A coding agent matched the Sonnet 4.5 description. A real-time application, a high-volume pipeline or a cost-sensitive deployment needing strong reasoning matched Haiku 4.5. These rankings describe the lineup at launch, and newer models have been released since.

*Which models were on the way out?*
October 28, 2025 brought two lifecycle events. The Claude Sonnet 3.5 models were retired, which means that every request to them returns an error. Claude Sonnet 3.7 had its deprecation announced that day.

*Did prices change on the day Sonnet 4.5 launched?*
Global endpoint pricing started on September 29, 2025 for Amazon Bedrock and Vertex AI. Customers of the Claude API itself were unaffected by it.

*Must I measure my input before asking for a very long response?*
No. The Claude API gained a stop reason, a value that explains why a response ended, for this case on September 29, 2025:

```
model_context_window_exceeded
```

With it, a developer can request the maximum possible tokens and skip calculating the input size.